**Q: My tooling reads `workspace_id` from each federation rule that the Claude API returns. I now see `workspace_ids` as well. Which one should I rely on?**

Prefer the plural field. In a returned `FederationRule` object, `workspace_id` is the legacy single-workspace binding. `workspace_ids` is an array of tagged IDs for the workspaces where the rule is enabled, and it is the preferred way to manage workspace enablement, together with the `/federation_rules/{federation_rule_id}/workspaces` sub-resource.

Your tooling should handle two exceptions. Older rules that carry only the legacy `workspace_id` binding may return an empty `workspace_ids`. And when `applies_to_all_workspaces` is true, `workspace_ids` is ignored at exchange time, because the rule is enabled for every workspace in the organization.